Analysts at an insurance brokerage adjust the effort setting by hand at the start of most chats, and their team lead keeps a sticky note reminding newcomers to do the same. The brokerage uses a Claude Enterprise plan.

An admin can set a default effort level, which applies to new conversations on the organization default model. In Organization settings > Models, under Default model, the effort level dropdown offers two kinds of choice. "Use Anthropic's recommended default effort" applies Anthropic's recommended level for the default model and updates automatically when recommendations change. Alternatively, the admin picks a specific level from the list. Clicking "Save changes" finishes the job.

The list depends on the model: available effort levels differ from one model to another, and some models don't support effort level settings at all.